Coming off a long shift, a nurse wants to see what her agent got done, redirect a job still in progress, and understand why it seems to remember earlier conversations.

Claude Duet shows what it has done and what it is doing in its task list, where each task has its own page. She can steer it mid-task. To carry context between tasks, Claude Duet keeps her conversation history and its own memory until she deletes her Claude Duet data, which she can do anytime from the app's settings.

There is a second source of memory too. Claude Duet uses the memory from her Claude account, so details Claude remembered from her earlier chats are visible.